**Q: Our helpdesk runs on Request Tracker, and a coworker mentioned that Claude can hook into it somehow. What would I look for, and how does it connect?**

Look for RT (Request Tracker), a plugin listed in the Claude marketplace. It is an MCP (Model Context Protocol) server, meaning that it gives Claude a set of named tools to call. The plugin connects Claude to a live RT (Request Tracker) instance, and it makes that connection via the REST2 API. Its marketplace listing sums it up this way: "MCP server for RT (Request Tracker) — search tickets, manage queues, add comments and replies, and update ticket fields."